Tomasz works in central IT for a hotel group whose brands are child organizations linked to one parent organization on Claude Enterprise. He assumed that checking a plugin at one of the brands meant asking that brand for its own key. The optional `organization_id` query parameter of Get Plugin Version, in the Claude Plugins API, removes that step for certain keys.

It applies to a `read:org_audit` or `read:compliance_org_data` key created for all of the parent organization's linked organizations (the latter scope is accepted only while the Compliance API is enabled). Such a key can name a child organization of that parent and read it instead of the organization the key was created in. The value is the child's UUID or its `org_`-prefixed ID:

```bash
curl "https://api.anthropic.com/v1/organizations/plugins/$PLUGIN_ID/versions/latest?organization_id=$ORG_ID" \
    -H 'anthropic-version: 2026-10-21' \
    -H "Authorization: Bearer $ANTHROPIC_API_KEY"
```